Giving a feature to one directory group across all organizations in a Claude for Government tenant is done on the tenant Config page. Turn a simple-value setting off, or leave an off-until-enabled product switch unset, then turn it on for the group. One limit remains: people outside the group can still get the feature if their organization turns it on, because locking it off for everyone else would hit the group as well. To protect the group's on from an organization's own value, lock it for the group with **Must use this value**.